**Is there a quick way to get a recurring revenue breakdown out of Windsor.ai for Finance?**

Run this command, which is included in the Windsor.ai for Finance plugin for Claude:

```
/mrr-report
```

MRR stands for monthly recurring revenue. The command reports that figure along with new, expansion, contraction and churned MRR, and it also reports active subscriptions. Its data comes from Stripe or Chargebee, two of the six services that the plugin covers through Windsor.ai. For weekly gross revenue, refunds and net revenue, the plugin has a separate command, `/revenue-report`.